The `/claim-chart` skill in Anthropic's claude-for-legal `litigation-legal` plugin tells Claude to close with the next-steps decision tree defined in the `## Outputs` section of CLAUDE.md. Claude customizes the options to what the skill just produced. There are five default branches: draft the X, escalate, get more facts, watch and wait, and something else. These are "a starting point, not a lock-in," and the lawyer picks.